Bolt's design system agent is a capability that StackBlitz built on the Claude Agent SDK. It lets product managers (PMs) and designers generate prototypes that are production-ready and on-brand, and they do not have to write code to do so. Anthropic's case study on Bolt described it as the tool's newest capability. A design system here means a company's guidelines, typography, spacing, layout and components.